Someone who holds the Owner or Primary Owner role on a Claude Team or Enterprise plan, or the Admin role in a Console organization, has the Claude permissions needed to connect Ping as the identity provider. The Claude role covers only half of the requirement. Access as a PingOne Environment Admin or a PingFederate Admin is also a prerequisite for single sign-on to Claude with Ping Identity.